Chat history in Claude for Excel is stored locally in the browser using IndexedDB. It is not synced across devices, and it can be cleared from Settings at any time. Reinstalling the add-in or switching between Claude add-ins does not remove it. Clearing it removes only the copy in the browser; the messages and attached files that Anthropic keeps are not deleted. After the September and October 2026 Microsoft 365 updates on Windows, some users were missing their chat history in the Claude add-in.